**Q: Can we restrict which servers people reach through SSH sessions in Claude Desktop? I assume the same setting would cover the Claude Code CLI too.**

The setting is `sshHostAllowlist`, an array of hostname patterns that limits the hosts a Claude Desktop SSH session can connect to. It won't cover the CLI: only the Desktop app reads the key. It goes in managed settings alone, meaning the settings your organization deploys.

Left unset, which is the default, it allows any host. The exception is a setup with a third-party provider, where SSH sessions are off by default.

An empty array turns SSH sessions off:

```json
{
  "sshHostAllowlist": []
}
```

If `managedSourcesBehavior` is `"merge"` in your highest-ranked source, sessions can stay on for hosts that another admin source lists.